A team that allows a higher cost per task for a Claude API workload still wants to separate free speed from paid speed. A measured latency search, which compares many changes on the project's eval, makes that split by reporting a pair of winners. One is capped at the current setup's cost per task and represents the gain without added spending. The other may spend up to the cost limit, and its lead over the first is the return on that spending. The pair is called the two results.